# Lab exercise: three edits that put a Go toolchain on Claude API version 2026-10-21

You inherit a project with a smoke-test script, a setup script and a Go program, all calling the Claude API directly on version `2023-06-01`. Make each edit, then compare it with the solution.

**Task 1: the smoke test.** It uses cURL with no SDK. Write a Messages API request on the new version.

*Solution.* Three headers and a JSON body go to the messages endpoint:

```bash
curl https://api.anthropic.com/v1/messages \
  -H "content-type: application/json" \
  -H "x-api-key: $ANTHROPIC_API_KEY" \
  -H "anthropic-version: 2026-10-21" \
  -d '{"model": "claude-opus-5-6", "max_tokens": 1024, "messages": [{"role": "user", "content": "Hello, Claude"}]}'
```

**Task 2: the setup script.** It installs the `ant` CLI like this and reports no problem. Explain why it must change.

```bash
go install 'github.com/anthropics/anthropic-cli/cmd/ant@latest'
```

*Solution.* That path resolves to the latest v1 release, and nothing warns you. Version 2.0.0 is the first `ant` release on `2026-10-21`, and its path includes `/v2`:

```bash
go install 'github.com/anthropics/anthropic-cli/v2/cmd/ant@latest'
```

A script that used Homebrew or the release downloads would need no new command.

**Task 3: the Go program.** It imports `github.com/anthropics/anthropic-sdk-go` and `github.com/anthropics/anthropic-sdk-go/option`. Move it to Go SDK 2.0.0.

*Solution.* A new major version of a Go module has a new import path, so start with the imports. Both must begin with `github.com/anthropics/anthropic-sdk-go/v2`, which makes the second one `github.com/anthropics/anthropic-sdk-go/v2/option`. After that, run:

```bash
go get github.com/anthropics/anthropic-sdk-go/v2
```